**Q: Timeouts on the gateway and proxies: raised. Provider: now `gateway`. Our self-hosted Claude Managed Agents replies are still streaming. What did I miss?**

The last step remains. Set `inference.gateway.streaming` to `false`, then apply the change to your server. Using the `gateway` provider is a prerequisite, but replies keep streaming under it while that setting is on. It's off by default for the `bedrock-invoke` and `vertex-raw-predict` formats.

You did the earlier steps in the right order: read timeouts on the model gateway and its proxies come first, the provider switch second, and the `streaming` setting third. Before applying, confirm that those read timeouts match `limits.model_call_timeout`, which is 20 minutes unless you changed it.